Oleg tries to cross-check two lists for his Claude Enterprise organization, the connectors that are turned on and those that members are barred from requesting in claude.ai. Joining on ID yields no matches. The reason is that the lists use different kinds of ID. In a Connector Request Block, returned by the beta endpoint `GET /v1/organizations/connector_request_blocks` with the header `anthropic-beta: ce-connectors-2026-09-16`, `directory_connector.id` is the tagged ID of the directory listing and carries the `mcpd_` prefix. An organization's enabled connector has a distinct ID with the `mcpsrv_` prefix, so the two should not be compared. The `mcpd_` ID is the same for every organization, which lets Oleg compare blocks across organizations by that value. The Connectors API is available to Claude Enterprise organizations only.